Airmail MCP is the connection between Claude and Airmail, an email client for macOS. With it in place, Claude can read emails, search them, compose new ones and organize them. The same connection lets Claude manage calendars and reminders, and it allows searching through contacts. These abilities are described in the Airmail listing in the Claude marketplace.